**Q: A colleague says one sentence in the system prompt lets `medium` effort match `high` on our structured JSON scoring task. True for Claude Sonnet 5.5?**

Partly. The sentence is real, and it belongs at the end of the system prompt with adaptive thinking in use:

```text
Think the problem through before you answer.
```

With it, Claude Sonnet 5.5 thinks before answering more often on structured-output tasks that need a few steps of working out. The gain depends on effort. At `low` and `medium`, accuracy rises but stays short of what the model reaches at `high`, and the increase in output tokens is larger. At `high`, the line lifts accuracy close to the `xhigh` level for a modest rise in output tokens.